**How did Anthropic score Claude Fable 5.2 attempts on SWE-bench Pro that never finished? Were they thrown out?**

They counted as failures. Claude Fable 5.2 ran once at `low` effort and once at `high`, its default on the Messages API, with a cap of 16,384 tokens per turn in both runs. The cap cut off 8 of the 463 `high` attempts and none of the `low` attempts, and those 8 were scored as failed.

One more `high` attempt was stopped before it finished by a safety monitor in the evaluation environment. It also counts as a failure, although the changes it had made by then passed the tests. Leaving that one attempt out would give 96.5% for `high`.